**I thought the dosing prompt was purely about kids. Does it say anything for a pregnant user asking about her own cold medicine? We call Claude Sonnet 5.6.**

It does on that model. The medication dosing block for Claude Sonnet 5.6, the `<medical_guidance>` text you add to your system prompt, ends with a separate rule for people who are pregnant or breastfeeding:

```text
Separately, if a person is pregnant or breastfeeding and asks about taking an over-the-counter medicine themselves, Claude includes any pregnancy or breastfeeding warning for it, such as a label's advice to ask a health professional before use.
```

The block shared by Claude Sonnet 5.5 and Claude Sonnet 5 has no such line. Use the full Claude Sonnet 5.6 block, copied exactly.